**Q: Hi all! When I look at the agent returned after creation, how can I tell an Anthropic skill from a custom one? And is the skill version a number I can compare?**

Check the `type` of each entry in `skills`. In the sample response of Create Agent (`POST /v1/agents`, Claude API Managed Agents beta, header `anthropic-beta: managed-agents-2026-04-01`), every entry has a `skill_id`, a `type` and a `version`:

```json
"skills": [
  {"skill_id": "xlsx", "type": "anthropic", "version": "1"},
  {"skill_id": "skill_011CZkZFNu9hAbo3jZPRgTmx", "type": "custom", "version": "2"}
]
```

An Anthropic skill has `"type": "anthropic"`, and a custom skill has `"type": "custom"`. A skill's `version` is a string such as `"1"` or `"2"`, unlike the agent's own top-level `version`, which is a number.